# Design note: repository settings can't loosen Claude Code's directory blocks

Repository settings are `.claude/settings.json`, plus `.claude/settings.local.json` unless git reports that file as untracked. Claude Code lets them tighten the read and write blocks, and several rules stop them from relaxing either one.

**Turning the write block off.** `permissions.blockWritesOutsideWorkingDirectories` (v2.1.314 or later) stops `Write`, `Edit`, and `NotebookEdit` from touching paths outside the working directories. It may appear in any settings file, and a single `true` among the files a session loads takes effect, whereas `false` counts as unset. A repository can therefore enable the block for itself but has no way to cancel yours. Ending it takes removing the key from each file that sets it, followed by a restart. Cloud sessions are a caveat: their file tools run in a container that serves as the boundary, so the key might not be applied.

**Choosing writable directories.** Writes are refused in a directory that only repository settings list under `additionalDirectories`, and in an `autoMemoryDirectory` that repository settings name. A worktree of an `isolation: worktree` subagent outside the working directories is refused too. Adding a working directory yourself resolves each case; for subagents, give `/add-dir` the existing `.claude/worktrees` directory at the repository root.

**Editing settings.** Since a settings file could lift the block, Claude Code refuses writes to settings files everywhere, whatever you add. Plan files, the scratchpad, a background session's `tmp` directory, and `.md` files in the project's auto memory are among the files that stay writable.

**Widening the sandbox.** With sandboxing and `permissions.blockReadsOutsideWorkingDirectories` (v2.1.257 or later) on, repository `allowRead` and `allowWrite` entries are disregarded. Claude Code itself re-opens the working directories, worktrees it creates in the session, the session temp directory, and needed parts of `~/.claude` such as skills and plugins.